Replacing a plugin in Claude for Government does not depend on how the old and new version numbers compare. An uploaded archive overwrites the existing plugin whether its number is higher, lower, or the same. Changing the number on every upload still matters, because older Claude Desktop versions need a new `version` value to pick up the change. What triggers the replacement is a match on the `name` field in the plugin's manifest, the JSON file at `.claude-plugin/plugin.json`.